**When plugins aren't on GitHub**

Noor curates plugins for a university computing department. One is on the department's own git server, one is published as a zip download, one is a package on npm, and one has to be generated on each person's machine. She'd like all four in a single list.

A Claude Code plugin marketplace handles this, because every entry in `marketplace.json` has its own `source`. Besides a relative path, `github` and `git-subdir`, four more source types exist:

- `url` is a git repository by URL, on any host, which suits the department server.
- `archive` is a zip file downloaded over HTTPS.
- `npm` is an npm package.
- `command` is a directory produced by running a command on the machine where the plugin is installed.

Noor picks each entry's type by where that plugin's files are stored.